Quality can still be computed on a day with no downtime export, so it keeps its point on the trend while OEE and downtime appear as gaps. Sample data for 31 August at Fairview illustrates this in Anthropic's claude-for-manufacturing plugin: `quality` is 0.981, `oee` is null, and `oee_basis` reads "not computed: no downtime export, so no availability". Only the metrics that could not be computed drop out. This case is the second record in the worked example of the pulse day record contract, which defines the daily per-site history written by `morning-plant-pulse`.